A solo developer building a language-exchange app wants her Android screen to update by itself whenever something changes in a Zoom call. She has spent an afternoon trying to subscribe to notifications from the native side, and nothing arrives in her JavaScript code.

The Zoom plugin for Claude, a partner-built plugin in the anthropics/knowledge-work-plugins repository, has native bridge notes that describe the likely cause. The bridge is the native layer beneath the Zoom Meeting SDK React Native wrapper. On Android, the notes say, it exposes lifecycle hooks, but its event emitter list, the set of events it can send up to the app, is currently empty.

She should not count on emitted events from the Android bridge for now. The notes recommend building state handling in the app itself, around command results and native UI transitions. On Android those results include the numeric codes that `joinMeeting` and `startMeeting` resolve.